The panel beside the conversation in Claude Cowork shows Claude's plan while it works. It lists what Claude intends to do, then the files it is reading and writing and the tools and skills it is using. Anthropic's guide to Claude Fable 5 presents the panel as the user's chance to catch problems early: a mistake that would otherwise surface in the finished output appears as one wrong step in the plan. The user can correct the plan in one sentence, and Claude adjusts without starting over.